**Worst case for our other teams if I cap the heavy workspace at 1.5M?** *Claude API, org limit for the model is 2M input tokens per minute.*

The worst case comes when the capped workspace uses its full 1,500,000 input tokens per minute, which leaves 500,000 of the organization's 2,000,000 for all other workspaces. Anything the capped workspace doesn't consume is added to that amount:

| Capped workspace's usage | Remaining for the rest |
| --- | --- |
| 1,500,000 | 500,000 |
| 1,000,000 | 1,000,000 |
| 0 | 2,000,000 |

So the cap works as a ceiling on that workspace, and its unused share stays open to the others. The organization's total remains 2,000,000, since a workspace limit can't raise it. Per-workspace rate limits can't be configured on Claude Platform on AWS.